**Q: I'd like to show users the agent's reasoning. Can I pull the text out of the thinking events in a Bedrock Managed Agents session?**

There is no text in them to pull. In the response of the beta List Events (Amazon Bedrock) endpoint, `GET /anthropic/v1/sessions/{session_id}/events`, an `agent.thinking` event only indicates that the agent is moving forward by way of extended thinking. It serves as a progress signal and is not a content carrier.

The event has three fields: `type` (always `"agent.thinking"`), `id` (the event's unique identifier) and `processed_at` (the time the thinking was produced). That is enough to tell that the agent is working. The agent's response in the conversation arrives as a separate event type, `agent.message`.